# The Zoom Phone API as Inventoried by the Zoom Plugin

The Zoom plugin is a partner-built Claude plugin kept in the anthropics/knowledge-work-plugins GitHub repository. Its rest-api skill carries a reference file for Zoom Phone, `skills/rest-api/references/phone.md`, which describes itself as the authoritative endpoint inventory for Phone and mirrors the official Zoom API Hub OpenAPI document for that product area.

Three measures describe the size of the API in that file. An *operation* is one HTTP method on one path, and there are 354 of them. A *path template* is a path that may contain placeholders such as `{userId}`, and there are 213; one template can carry several methods. A *tag* is a named group of operations, and there are 47.

The operations are spread unevenly. Outbound Calling is the largest tag with 24 operations, followed by Users with 18. Call Queues and Common Areas have 17 each, Shared Line Group has 16, Call Logs 15, Auto Receptionists 13 and Sites 12. At the other end, Shared Line Appearance and SMS Consent hold a single operation apiece.

Read by subject, the tags fall into recognizable areas, among them:

- **Call routing:** Auto Receptionists, IVR, Call Queues, Call Handling, Routing Rules and Group Call Pickup.
- **Messaging:** SMS, SMS Campaign, SMS Consent and Fax.
- **Emergency services:** Emergency Addresses and Emergency Service Locations.
- **Devices:** Phone Devices, Device Line Keys, Firmware Update Rules and Provision Templates.

Recordings, Voicemails, Reports, Dashboard and Zoom Rooms each have a tag of their own as well.